**Same edited transcript, no `prefix_mismatch_behavior` set. Claude Haiku 5.5 accepted it and Claude Fable 5.2 refused. Bug?**

That difference matches what has been observed on each model. Both run the preserved-thinking prefix check, which verifies that the conversation before a replayed `thinking` block is unchanged, but they treat a failure differently when `prefix_mismatch_behavior` is unset.

Observed on 2026-10-14, Claude Haiku 5.5 recorded the failure as a `thinking_mismatch_allowed` entry. Observed on 2026-11-25 on the Claude API, Claude Fable 5.2 returned a 400, whether or not the request carried the preserved-thinking beta header. Claude Fable 5.2 enforces the check for every account and has no record-only mode, so an edited history gets through there only when the request sets `"drop_block"`.